**Retrospective: what surprised us after our admin accepted the EFS terms**

*Background.* We planned a small pilot of Enterprise Frontier Safeguards (EFS, in beta) on Claude Platform on AWS, limited to one new workspace. We assumed that nothing outside that workspace would change. That assumption was wrong, because accepting the terms changes more than the workspaces intended for EFS.

*Surprise 1: a second organization changed.* Acceptance turned on the Compliance API for the pilot organization and also for another eligible organization linked to our Verification Portal profile (https://portal.anthropic.com). An organization that we link to the profile later can get it too. Our parent organization did not receive it from the pilot organization, and neither did the other organizations under that parent. The Compliance API doesn't spread from a Claude Console organization along that hierarchy.

*Surprise 2: there was no off switch.* The Compliance API began recording activity, and we can't disable it ourselves in a Claude Console organization that has EFS.

*Surprise 3: retained copies outlast settings.* Once an organization has access, workspaces configured to retain data may keep copies of API requests and responses, whether they use Anthropic-managed storage or our own bucket. Changing workspace or organization settings afterward leaves those copies in place. Our team can read a copy only if we connect **Safety Case and Transcript storage** or if Anthropic flags that copy for our review.

*What we should have read first.* Three main changes need review before anyone accepts:

1. Access Transparency, which records Anthropic personnel access to the data it covers, can't be turned off once it's on.
2. The Compliance API turns on and starts recording activity.
3. Anthropic can copy data to your storage.

*Action item.* Before a future enrollment, list every organization linked to the Verification Portal profile and every workspace that retains data.